Claude Team and Enterprise plans are covered by Anthropic's Commercial Terms and Data Processing Addendum, or by the institution's own agreement. A person on either plan who wants to ask Claude how their data is handled should first ask their administrator which of these applies. That document is the one to give Claude in a claude.ai chat, in place of the link to Anthropic's privacy policy.